**The "How Claude uses the apps you allow" setting**

**How Claude uses the apps you allow** is a Claude Code setting, reached by running `/config`, that affects computer use, the macOS feature through which Claude controls apps on your screen. Setting it to **Full control** lets Claude take over the whole screen without asking first. Otherwise, when Claude is working in the background (macOS 15 or later, Claude Code v2.1.340 or later) and needs the entire screen, it requests full control, unless an approval you gave earlier still applies. Computer use covers Pro, Max, and Ultra plans and is in public beta for Team and Enterprise.